A gateway routing alias that Claude Desktop on third-party (3P) doesn't recognize gets an assumed context window of 200K tokens, even when it routes to Claude Sonnet 5, a model with a native 1M window. To let sessions run past 200K tokens without compacting, tell the app which model the alias stands for by setting `behavesAs` (version 4.29.0 or later) on its `inferenceModels` entry: `{"name": "acme-claude-sonnet", "behavesAs": "claude-sonnet-5"}`. The change takes effect for new sessions on the alias after users relaunch the app, and it suits only a model that accepts such requests.